# What Changes and What Stays: An Inventory for First-Party Code

Suppose a support tool has a Python worker and a TypeScript server, both written against the first-party Claude API. It is moving to Claude Platform on AWS, where Anthropic operates the service over AWS infrastructure. Sorting the code into two lists shows the size of the job.

## Changes

**The install command.** Python adds an extra with `pip install -U "anthropic[aws]"`. TypeScript adds a package with `npm install @anthropic-ai/aws-sdk`.

**The constructor.** The Python worker's `client = Anthropic()` becomes:

```python
from anthropic import AnthropicAWS

client = AnthropicAWS()
```

The TypeScript server gets the following, where the suffix is `Aws` rather than Python's `AWS`:

```typescript
import AnthropicAws from "@anthropic-ai/aws-sdk";

const client = new AnthropicAws();
```

**The environment.** With no constructor arguments, the region comes from `AWS_REGION` and the workspace ID from `ANTHROPIC_AWS_WORKSPACE_ID`. Both are required.

## Stays

**The calls.** Once built, the client is used exactly as `Anthropic()` was. That covers `client.messages.create(...)`, the `client.beta.sessions.*` methods and the rest, subject to some per-feature exceptions in availability. This Python request needs no edit:

```python
client.messages.create(
    model="claude-opus-5-6",
    max_tokens=1024,
    messages=[{"role": "user", "content": "Hello"}],
)
```

**The model IDs.** Strings such as `claude-opus-5-6` and `claude-sonnet-5-6` are kept bare. Adding `anthropic.` in front would turn them into the style used by Amazon Bedrock, which is a different, AWS-run service, so no prefix is added during the move.